Priya manages a small accounting team that has started using AI tools. She keeps seeing two reactions. Some colleagues trust every answer, and others dismiss the tools entirely. She wants structured learning that she can assign, with a clear finish line so that people know when they are done.

The Claude Academy course "AI Capabilities and Limitations" fits that goal. It has 13 lessons, followed by a course quiz and a completion badge. The lessons give Priya a fixed amount of material to assign, and the quiz and the badge mark the end.

She can ask each colleague to find "AI Capabilities and Limitations" among the courses on Claude Academy, work from lesson 1 to lesson 13, and then take the Course Quiz. The completion badge is the last item in the course outline, after the quiz.